Tomasz, a data analyst, wants July's Claude Code activity for a monthly report. He sends one request with the first of July as the date, expects thirty-one days of results, and finds that every record belongs to July 1.

That is how the Claude Code Usage Report works. This beta endpoint of the Claude API, `GET /v1/organizations/usage_report/claude_code`, requires the query parameter `starting_at`, and despite the name it does not open a date range. It selects one day, and the response holds metrics for that single day only. The value is a UTC date written as YYYY-MM-DD:

```bash
curl -G https://api.anthropic.com/v1/organizations/usage_report/claude_code \
    -H 'anthropic-version: 2026-10-21' \
    -H "Authorization: Bearer $ANTHROPIC_API_KEY" \
    -d 'starting_at=2026-07-02'
```

To cover the month, Tomasz makes a request for each date from `2026-07-01` through `2026-07-31` and combines the results himself.